A junior attorney at a museum is preparing her first request to have copied catalogue text removed from a website. She knows the sender has to declare an honest conviction that the copying is not allowed, and she wants the exact requirement.

DMCA §512(c)(3)(A)(v) requires a takedown notice to include "a statement that the complaining party has a good faith belief that use of the material in the manner complained of is not authorized by the copyright owner, its agent, or the law." The takedown skill in the ip-legal plugin of Anthropic's claude-for-legal repository handles this in Step 4 of `/ip-legal:takedown --send`, where the sender forms the belief on the record. When drafting, it uses this adapted wording: "I have a good faith belief that use of the copyrighted material described above is not authorized by the copyright owner, its agent, or the law."